A coordinator of a tissue atlas project is planning three jobs for her analysts: merging droplet data from 10x with Smart-seq2 data, pooling results from several independent studies, and eventually building one very large integrated atlas. She needs to know which model to assign to each.

For all three, the scvi-tools skill in Anthropic's bio-research plugin gives the same answer. Its sysVI reference, `batch_correction_sysvi.md`, has a table of scenarios and recommended models, and it lists sysVI for "10x vs Smart-seq2", for "Cross-study integration" and for "Atlas-scale integration". sysVI, or System Variational Inference, extends scVI and is designed for integrating data across major technological or study differences. It treats technology, study and lab effects as system variation, kept apart from biological variation such as cell type. Her first job crosses technologies, the second crosses studies, and the third works at atlas scale.